**Finding out why a sign-out was refused**

Several different refusals share the statuses `400` and `403` when a member is signed out through the Claude API, so the status alone does not identify the cause. The beta Sign Out User endpoint for Claude Enterprise organizations (`POST /v1/organizations/users/{user_id}/sign_out`) explains each refusal in the error it returns. Besides codes about who may be signed out, `sandbox_egress_restricted` (`403`) and the general HTTP errors are possible. The specific code is read from `error.details.error_code` in the response body.